**A delivered price versus an ex-works price**

Two bids can rest on different freight terms, one delivered and one ex-works, without anyone noticing before the invoice arrives. This happens when suppliers are left to assume their own terms. The fix is for the quote request to declare the Incoterms or freight basis, the packaging and the payment terms that all bids must use. `bid-comparability.md`, in the Claude for Manufacturing plugin's supplier-quote-request skill, calls these terms the commercial basis.